**Glossary: five terms for retiring vault data in Claude Managed Agents**

Claude Managed Agents (beta) stores third-party credentials in vaults so that a session can reference them by ID. These terms describe how that data is taken out of service.

**Vault.** The collection of credentials associated with one end user. Its ID looks like `vlt_01ABC...`.

**Credential key.** The value that identifies what a credential is for: an `mcp_server_url` or a `secret_name`. The key is separate from the secret. Archiving a credential wipes the secret payload, yet the key stays readable on the record, so you can still tell what the credential was once used for.

**Archive.** A retirement that removes secret material and keeps the record. It comes in two sizes, each with its own endpoint:

```
POST /v1/vaults/{id}/archive
POST /v1/vaults/{id}/credentials/{cred_id}/archive
```

The first retires an entire vault, and the second retires one credential within a vault. Neither call leaves the stored secret in place.

**Cascade.** The effect of the vault-level archive call on the vault's contents. One request reaches every credential inside: each secret is purged, and each record is held for auditing. A loop that archives the credentials individually before archiving their vault does redundant work.

**Hard delete.** What the delete operation performs on a vault or a credential. Nothing is retained afterward, including the record itself. Delete and archive are the two available ways to retire either resource, and only archive preserves an audit trail, so archive is the operation to pick when that trail has to survive.